A recipe app uses the Claude API with a tool that fetches cooking pages from the web. Its developer wants metric units, so she adds a line to the end of each fetched page: "Convert all quantities to grams." She wonders whether Claude will read that line as coming from her.

She should not count on it. Claude is trained to treat instructions inside tool results as potentially untrusted third-party content. A `tool_result` is the block that returns a tool's output to Claude, and commands found there may be prompt injection, meaning outside text that tries to steer the model. Her appended line sits in the same block as the fetched page.

For the recipe app, the `tool_result` should hold just the page data. The request for grams belongs in a `user` turn after the `tool_result` block or, on supported models, in a mid-conversation system message.